**`client.organization().analytics()` and its sub-resources**

`client.organization().analytics()` in the Anthropic Rust SDK groups seven sub-resources: `summaries()`, `users()`, `apps().chat().projects()`, `connectors()`, `plugins()`, `skills()` and `artifacts()`. Every one of them has exactly one method, `list`. That method sends a `GET` request to a path under `/v1/organizations/analytics/` and, when awaited, returns a `Page` whose item type depends on the sub-resource.

```rust
// params: SummaryListParams
client.organization().analytics().summaries().list(params).await;
```